**Great for the author, vague for everyone else**

Wei spent an afternoon with Claude Code drafting a skill, a `SKILL.md` instruction file, for reviewing SQL migrations. In that same conversation it performed well. A colleague tried it the next morning and got a review that skipped half the checks Wei cared about.

Wei tested in the wrong place. Leftover context from authoring a skill masks gaps in the written instructions, so a test in the authoring conversation can pass on things the file never says.

The fix is a baseline comparison:

1. Collect a few realistic prompts.
2. Run each one in a fresh session with the skill available.
3. Run each one again in a fresh session with the skill turned off. For a personal or project skill, that means setting it to `"off"` in the `skillOverrides` setting.
4. Compare the results.

A skill that a plugin provides is compared with `claude plugin eval` instead.